`CacheControl::ephemeral()` creates the cache control value for Claude API prompt caching in the Rust SDK (the `anthropic` crate, beta). Set on a `TextBlockParam`, it places an explicit cache breakpoint on that block. To cache a long system prompt, wrap the prompt in such a block and give it to `params.system(...)` inside an array. `CacheControl` and `TextBlockParam` both come from `anthropic::types::messages`.

```rust
use anthropic::types::messages::{CacheControl, TextBlockParam};

let system = TextBlockParam::new(long_system_prompt).cache_control(CacheControl::ephemeral());
let message = client.messages().create(params.system([system])).await?;
```